**Q: Same edited conversation, two results on Claude Opus 5.6: the live request is rejected, but the overnight batch version goes through. Is one of them a bug?**

Neither is. The two request types have different defaults. Both face the prefix check, in which the API verifies that the `system` prompt, `tools`, and messages before a returned thinking block are unchanged. A regular Messages API request that fails it gets a 400 error by default, saying the block is "bound to a different conversation". A Message Batches item that fails it gets no error by default, and the API can drop the failing thinking blocks instead. An error-free batch item on Claude Opus 5.6 therefore doesn't show that your history passed the check.